**A template that needs another server's tool**

Wei authors a travel server, and its planning template tells the AI to check the forecast for the trip dates. His server has no weather data, so he has begun wrapping a forecast service himself, believing the template can only reach tools that sit beside it.

The Model Context Protocol (MCP) doesn't confine a prompt that way. The AI application exposes the tools from all of its connected servers to the model. A prompt, the instruction template a user invokes, may come from one server and still lead the model to call a tool on another.

With a Travel Server, a Weather Server and a Calendar/Email Server connected to one application, the Travel Server's "Plan a vacation" prompt can lead to a `checkWeather` call on the Weather Server. Wei's template can simply ask for a weather check, provided the application has the Weather Server connected.